When an agent built on the Claude API misbehaves or the code around it breaks, OpenTelemetry traces give the full record of each request, and the partner platform described for that debugging is Sentry. When the need is monitoring agents and running simulations, the partner described that way is Raindrop. Traces from the Claude API and the Anthropic SDK can go to either one, or to another platform that accepts OTLP (OpenTelemetry Protocol).